**Trailing newline in an assistant turn: does it matter?**

*Our prompt templates all end in a line break. One fills the last `assistant` message for Claude Haiku 4.5, and those calls get rejected. Surely whitespace is harmless?*

It isn't harmless there. Text in an `assistant` message placed last in `messages` is a prefill, which Claude continues. Claude 4.5 and earlier models accept a prefill unless the model is retired on your platform, but the Claude API returns a 400 error when the prefill ends with whitespace. The error's `message` names the cause, so log it. Trim the end in Python before sending:

```python
prefill = "Verdict:\n"
messages = [
    {"role": "user", "content": "Is this review positive? 'Loved it.'"},
    {"role": "assistant", "content": prefill.rstrip()},
]
```

On all other Claude models, trimming won't help, because any prefill returns a 400 error.